**"Agent Harness Design: 3 Patterns for Harnessing Claude's Intelligence"**

"Agent Harness Design: 3 Patterns for Harnessing Claude's Intelligence" is an article published on April 2, 2026. Its author is Lance Martin, a member of technical staff on the Claude Platform team. The article covers agent harnesses, the software scaffolding that turns a model into a working agent. For using all the tools and patterns it discusses, it points readers to Anthropic's claude-api skill.